**We have a teammate lobbying to add some previous-generation Claude models to our latency benchmark. Another wants to test the bigger current ones. Who's right?**

The second teammate is right by default. A latency sweep on a Claude API workload covers the current generation in both directions, above the model you run today as well as below it, limited to models that your account can call. Larger models belong because one at lower effort can outperform a smaller model at higher effort.

Older models aren't included automatically. They enter in two situations: the project runs one right now, or the person requesting the search asks for them. If your team decides it wants previous-generation models measured, that request is enough to add them.